**I'd rather not `export` my Anthropic key at all. Is there a pipe-friendly option in `ant`?**

There is. The `ant` CLI v2.0.0 takes an API key on standard input with `--api-key-stdin`, and an authentication token with `--auth-token-stdin`. Put the command that reads from your secret manager on the left of the pipe:

```bash
op read op://vault/anthropic/api-key | ant --api-key-stdin models list
```

One limit comes with it. Each of these flags reads all of standard input, so nothing is left there for a request body. A command that uses either flag has to take its request body from flags.